**Models get retired constantly. How does Atlassian decide which to use, and what happens when one goes away?**

The team building a capability makes the choice. According to Anthropic's Atlassian case study, that team writes its own evaluations, benchmarks models on quality and cost, and deploys the best performer. When a vendor retires a model, Atlassian swaps in a newer one without re-architecting. Sherif Mansour, Atlassian's Head of AI, said a long-term roadmap in AI is "probably no more than three months these days." He added that what matters most for organizations is giving teams a set of tools to respond to change quickly.